A property-management firm is building a dropdown for its Claude spending report. It should offer only those labels that employees can attach to their own conversations, and the developer's hard-coded list has already gone stale.

List Project Tag Keys has the answer. Members can add a tag to chats and sessions when that tag's `allow_on_chats_and_sessions` is `true` there. The field is `allowOnChatsAndSessions` in Java and PHP, and `AllowOnChatsAndSessions` in C# and Go. The request takes an Enterprise Admin API key with the `read:project_tags` scope.

The dropdown can load the tag keys and keep those where the field is `true`. A chosen key then goes to the usage and cost analytics API (beta, header `analytics-usage-cost-2026-08-24`) in the chat and session tag form, such as `group_by[]=tags.claude_apps[cost_code]`. Report rows show each key as it's stored, which is also how the list returns it.